A region stored in the AWS configuration file is not usable by the version of the Anthropic C# SDK installed for Amazon Bedrock's `bedrock-runtime` endpoint, so the developer supplies it through the `AWS_REGION` environment variable. If the same C# project references the `Anthropic` package, its version has to be lower than 13. Both rules accompany release 0.14.1 of the Bedrock package, installed with `dotnet add package Anthropic.Bedrock --version 0.14.1`.